**Logging the archive time without a second request**

A script that archives agents often needs to write down when each one was taken out of use. In the Claude Managed Agents beta, the archive call itself returns that timestamp, so the script can log it straight from the response. Keep in mind that the archive cannot be undone. Python code finds the time in `archived_at`; the equivalent is `ArchivedAt` for Go and C# and `archivedAt` for PHP and Java.

```python
result = client.beta.agents.archive(agent.id)
print(agent.id, result.archived_at.isoformat())
```